It is late on Friday, and Amara, an Owner at an architecture firm on Claude Enterprise, has just switched the User provisioning section away from manual invitations. A preview says 60 members will be removed. She expected two.

She should cancel. After selecting Just-in-time (JIT) or SCIM directory sync in Claude or Claude Console, an admin must not click "Save changes" until all users are assigned to the Anthropic application in the Identity Provider (IdP). Saving triggers the initial provisioning, and users who aren't properly assigned are deprovisioned from the organization.

Where it is available, the admin console previews what the sync will change, including how many members will be removed, before it applies. Amara cancels, assigns the missing staff to the Anthropic application in the IdP, and confirms only once the removal count matches what she expects.